**I trimmed my Agent Skill until Claude Opus handled it perfectly. Is that the final version?**

*I figured that if the powerful reasoning model is happy, the instructions must be right. We'll also run the Skill on Claude Haiku.*

Not necessarily. Instructions that work perfectly for Claude Opus might need more detail for Claude Haiku, the fast and economical model, because a Skill's effectiveness depends on the model it is added to. A perfect result on Claude Opus tells you about Claude Opus.

Because you intend to use one Skill across both models, the target is a set of instructions that works well with each of them. Run the trimmed version on Claude Haiku, check whether it gives enough guidance, and add detail where it falls short. Then confirm that it still avoids over-explaining for Claude Opus.